**`run_tools_eagerly`: default, switch and risk**

`run_tools_eagerly=True`, passed with `stream=True` to the tool runner in Anthropic's Python SDK, turns on early start for the beta browser and computer toolsets. TypeScript uses `runToolsEagerly: true` and `stream: true`. By default the runner waits for Claude's response to end before running the turn's calls; with early start, a call can begin mid-stream. A started call can't be taken back. If the response is cut off, for example at `max_tokens`, or your loop stops early, the action occurs and Claude never reads the result.